**Q: Once a Claude response comes back in Java, how do I print the reasoning separately from the answer?**

A response from `client.messages().create(params)` holds a list of content blocks, available through `.content()`. Loop over them and check each `ContentBlock` for a thinking variant and a text variant:

```java
import com.anthropic.models.messages.ContentBlock;

for (ContentBlock block : client.messages().create(params).content()) {
    block.thinking().ifPresent(t -> System.out.println("[thinking] " + t.thinking()));
    block.text().ifPresent(t -> System.out.println(t.text()));
}
```

Here `client` is an `AnthropicClient` and `params` is your `MessageCreateParams`. On Fable and Mythos 5, 5.1 and 5.2, Opus 4.7+ and Sonnet 5+, the thinking text is empty by default. Setting `.display(ThinkingConfigAdaptive.Display.SUMMARIZED)` on the `ThinkingConfigAdaptive` builder requests a summary.